The Claude for Google Workspace add-on, in beta on all paid Claude plans as of October 6, 2026, is installed from the Google Workspace Marketplace. After installing it, a user opens a file and goes to Extensions > Claude > Open Claude. Admins can deploy the add-on to their domain or to selected groups from the Google Admin console.